**How to install the Claude Desktop beta on Ubuntu or Debian**

Claude Desktop is Anthropic's desktop app for Claude, and its Linux version entered beta on June 30, 2026. These steps take a Linux machine from a first check to routine updates.

**1. Check the system.** The beta supports Ubuntu and Debian. The machine's architecture should be either x64 or arm64, since the app runs on both. A Debian machine on arm64 qualifies, and so does an Ubuntu machine on x64.

**2. Check the plan.** Anthropic's announcement states that all paid plans include chat, Claude Cowork, and Claude Code, the three parts that the app brings together.

**3. Add the repository.** Claude Desktop is installed from an apt repository, a package source that Anthropic provides. Add Anthropic's apt repository to the system first, before running the install command.

**4. Install the package.** The package is named `claude-desktop`. With the repository in place, run:

```
sudo apt install claude-desktop
```

**5. Keep it current.** After this installation, new versions of Claude Desktop come along with the regular system package updates. Someone who already updates the packages on an Ubuntu or Debian machine as a routine receives Claude Desktop updates in that same routine.